# Troubleshooting: the Claude for M365 add-in stops at "Enter model name"

**Symptom.** A user of Claude for Excel, PowerPoint, Word, or Outlook connects through an LLM gateway (a service such as LiteLLM, Portkey, or Kong that routes requests to the organization's chosen provider), and sign-in halts at a screen titled "Enter model name".

**Meaning.** The add-in looked for Claude models while connecting and found none that it could use. This screen is the usual sign of that problem on a gateway. The direct paths to Amazon Bedrock, Vertex AI, and Microsoft Foundry usually report it as a connection error that starts with "No Claude model" or "Model unavailable".

**Cause and fix.** Start from the gateway's `gateway_api_format` value.

With `gateway_api_format: anthropic`, the screen says that it could not retrieve the model list. That wording covers two different situations, so look at what `GET /v1/models` returns:

| What the list contains | What went wrong | What to do |
| - | - | - |
| No Claude models | The add-in had nothing to pick from | The IT team corrects the list or gives the user a model ID to enter |
| Claude models | Test requests to the listed models failed | The IT team corrects the list or allows the user's token to call those models |

In the second row, typing an ID by hand usually achieves nothing, because the add-in replaces any ID that is absent from the list.

With `gateway_api_format: bedrock` or `vertex`, the add-in sent test requests to its built-in models and none of them responded. Ask the IT team to confirm that the gateway routes to a region or project where Claude models are enabled.